# Questions and answers: how Claude Code handles remote dependencies at startup

**Can an organization stop Claude Code from starting until managed settings are current?**
Yes. The `forceRemoteSettingsRefresh` policy setting, added in version 2.1.92 (April 4, 2026), made the CLI block startup until remote managed settings had been freshly fetched. If the fetch failed, the CLI exited, a behavior called fail-closed.

**What happens to the plugin marketplace cache when `git pull` fails?**
Claude Code 2.1.90 (April 1, 2026) added `CLAUDE_CODE_PLUGIN_KEEP_MARKETPLACE_ON_FAILURE` for this case. The environment variable kept the existing marketplace cache after a failed pull, which suited offline environments.

**Does one slow MCP server hold up everything?**
Version 2.1.89 (April 1, 2026) bounded connections to `--mcp-config` servers at 5 seconds instead of blocking on the slowest one. For `-p` mode it also added a way to skip the MCP connection wait altogether:

```bash
MCP_CONNECTION_NONBLOCKING=true
```

**How do these three differ?**
They answer trouble in different ways. The policy setting refused to run without a fresh fetch. The marketplace variable held on to what was already cached. The MCP variable went ahead without waiting, and it was added for `-p` mode.

**Is there a guided way to check AWS credentials when setting up Bedrock?**
The interactive Bedrock setup wizard from 2.1.92 included credential verification. Its other parts were AWS authentication, region configuration and model pinning. It was reached from the login screen by selecting "3rd-party platform".